**Worked example: growing a sales team's Agent Skills on Claude Platform**

A company wants Claude to support its sales team through Agent Skills, which are directories of instructions centered on a `SKILL.md` file.

**Plan.** The first of the six lifecycle steps (plan, create and review, test, deploy, monitor, iterate or deprecate) is finding workflows that are repetitive, error-prone or reliant on specialized knowledge, then mapping them to roles. The team selects three sales workflows as candidates.

**Start narrow.** Each workflow gets its own Skill: `formatting-sales-reports`, `querying-pipeline-data` and `updating-crm-records`.

**Write test queries.** Each author submits 3–5 representative queries. For `formatting-sales-reports`, an illustrative suite is:

- Should trigger: "Format this quarter's sales report."
- Should not trigger: "What time is the team meeting?"
- Ambiguous edge case: "Take a look at these sales numbers."

**Test.** Every Skill runs alone and then with the existing Skills. Reviewers confirm triggering accuracy, output quality and no regressions in the active set before approving production use.

**Watch recall.** Recall here means picking the relevant Skill for a query. Each added name and description competes for attention in the system prompt, and an oversized set risks wrong or missed selections. The team measures recall accuracy with its suite after each addition and stops adding if performance drops.

**Consolidate.** Once usage patterns are clear, the team drafts a combined Skill, `sales-operations`. It replaces the three originals only after evaluations confirm equivalent performance.